**View (MCP Apps in Claude)**

A view is one rendered instance of an MCP App's UI in Claude. On the web and in Claude Desktop, a view can appear in three places:

- **The conversation**: the view appears inline.
- **The side panel**: the view appears in a panel next to the conversation, and the conversation stays visible.
- **Full screen**: the view fills the chat area.

Not every organization or conversation has the side panel.